Desktop control worked well for an animation studio's render-queue agent until the team added the bash tool so that Claude Opus 5.5 could list output folders. Clicks and typing still run, but the shell commands never do.

The cause is the filter in their Python processing function for the computer use tool (`computer_toolset_20260801`). The check `block.toolset_name != "computer"` followed by `continue` passes over every `tool_use` block from another tool, which is harmless only while the computer toolset is declared alone. Tools added to the same `tools` array, whether bash, the text editor tool, or custom definitions, need their own routing at that point:

```python
for block in response.content:
    if block.type != "tool_use":
        continue
    if block.toolset_name != "computer":
        tool_results.append(route_other_tool(block))  # the studio's own function
        continue
    # computer actions are handled below
```

`toolset_name` also separates same-named members, such as `screenshot`, when the browser use tool is declared too.